Clients of Ingrid's Model Context Protocol server can see that their data export has finished, but they have no way to get the output, because her status check returns only a status word. In MCP Tasks, the extension for long-running operations, the `tasks/get` method delivers both progress and outcome.

On each poll, the server returns the current task state. For terminal states it adds the outcome: a `completed` task includes the `result` field, and a `failed` task includes the `error` field. The `result` contains what the original request would have returned synchronously, and the `error` contains the JSON-RPC error. Ingrid should extend her `tasks/get` handler so that a finished export carries its `result` and a broken one carries its `error`.